Receipts photographed on business trips are already transcribed to text; an expense tracker's developer now wants vendor, date and total back as machine-readable data. Testing Claude with his OpenAI client code, he asks for generic JSON mode and receives a 400 error.

Through the Claude API's OpenAI SDK compatibility layer, `response_format` accepts one type only: `json_schema` with `strict: true`. A request that sets `json_object` or `text` returns a 400 error. He therefore writes a JSON Schema for the three fields and sends it that way.

The schema's keywords matter too. Except on Claude 5.5 and earlier models, a keyword that isn't part of JSON Schema, such as a custom `x-order`, makes the request return a 400 error. `nullable` is the exception: the layer accepts it on strings, numbers, booleans, arrays and enums, but not on objects, next to `anyOf`, `allOf` or `$ref`, or inside `allOf`.